Claude Sheets, the spreadsheet feature in Claude, gained several spreadsheet capabilities when it became generally available. Anthropic's changelog entry lists pivot tables, filter views, more functions and room for larger sheets. These came in addition to the four named features in the same announcement, which were connected sheets, dynamic sheets, custom visuals and walkthroughs.